After a merger, an IT director at a retail group inherits three development teams. One reaches Claude Code through Amazon's cloud, another through Google's, and the third through Microsoft's. She wants an upper limit on effort and worries that it will work for only some of them.

The Claude Code setting `maxEffortLevel`, which caps the effort level, covers all three. According to Anthropic's changelog, the cap applies on every provider, and the entry names Amazon Bedrock, Google Cloud, and Microsoft Foundry as included. The director therefore doesn't need a different setting for each cloud. She uses the same `maxEffortLevel` name, placed at the top level of the settings or per model under `modelSettings`, and the cap holds whichever provider a team uses.